**How quickly did Descript get up to speed on Claude Opus 4.6, and what was the team working on next?**

It took half a day from the release of Claude Opus 4.6 for Descript to understand the model's strengths and weaknesses, which made it Descript's fastest model integration to that point. At the time of Anthropic's Descript case study, the team's focus was multi-turn success metrics for Underlord, its Claude-powered video editing agent. The aim was to move beyond evaluating single queries and to understand how well the agent performs across entire collaborative editing sessions.